**Naming the access-token audience for a Claude Desktop on 3P gateway**

An identity provider that supports RFC 8707 lets Claude Desktop on third-party (3P) name the gateway or proxy as the audience of an access token, either by https URL or by AD FS relying-party identifier. This applies only when `bearerTokenType` is `access_token`, and Entra ID deployments should not use it. Any change forces users through a new sign-in. The attribute is `resource`, found in the deprecated, still functional `inferenceGatewayOidc` object.